**Q: Where do a sub-agent's own instructions go in the Agent SDK workshop, and who should I address them to?**

Put them in `prompt`. For a sub-agent defined with `AgentDefinition` in Anthropic's Agent SDK workshop (anthropics/agent-sdk-workshop, Python), that field is the sub-agent's system prompt, so you write it from the sub-agent's perspective, in the "You are a..." style. The workshop's translator opens its `prompt` with "You are a professional translator. You will receive text and a target language." It goes on to ask for an accurate, natural-sounding translation that preserves tone and register.

Keep this distinct from `description`, which takes the main agent's perspective and tells it when to delegate work to the sub-agent.